Three weeks into a new job, an account executive keeps losing time hunting for answers scattered over many company systems. His manager wonders whether one tool could help staff find information and also finish tasks that span several apps.

Glean is meant for that. It is one of the productivity apps that Anthropic announced on November 4, 2026 for Claude Marketplace, its catalog of partner tools and services. In Anthropic's description, Glean connects company knowledge and workflows across systems.

That connection serves two purposes for employees. Glean helps them find answers, and it helps them complete multi-step tasks across connected apps. The word "connected" sets the scope: the tasks run across apps that are linked to it. The manager can find Glean on Claude Marketplace and request to buy from its listing.